**Flip rate estimated from the no-change control**

The same-environment flip rate reflects how often eval results change when neither the app nor the environment does. While hill-climbing a Claude-powered app, re-running a no-change control (the app scored without the candidate edit) estimates this rate for free. The estimate marks a noise floor. The keep gate, the threshold an edit must clear to be retained, should not be set inside that floor.